**Cleaning up code without changing what it does**

A developer may want code that is clearer, more consistent and easier to maintain while every original function and behavior stays intact. The Claude plugin marketplace on claude.com lists a plugin built for that purpose. It takes the form of an autonomous agent, and its one-line summary reads: "Agent that simplifies and refines code for clarity, consistency, and maintainability while preserving functionality". The plugin's name is Code Simplifier.